**Q: What does the Claude Office add-in's Bedrock setup actually create in my AWS account?**

It makes three `aws iam` calls. The claude-for-msft-365-install setup wizard (`/claude-for-msft-365-install:setup`) runs them so that the add-in can call AWS Bedrock directly:

1. `aws iam create-open-id-connect-provider` registers an OIDC identity provider for the issuer `login.microsoftonline.com/<TENANT_ID>/v2.0`, where `<TENANT_ID>` is your Azure tenant ID.
2. `aws iam create-role` creates a role named `ClaudeBedrockAccess`, whose trust policy refers to that provider.
3. `aws iam put-role-policy` adds a policy named `BedrockInvoke` to the role, which grants the Bedrock invoke permissions.

The result is one identity provider, one role and one policy on that role.